A legal-drafting startup serves Claude to law firms from its Google Cloud project. It has just moved to a new storage bucket and a new encryption key, and an engineer tidying up unused resources wants to delete the old pair that afternoon.

Deleting them would be a mistake. The startup runs Enterprise Frontier Safeguards (EFS), a beta feature that Google Cloud calls Preview, on Claude Models on Google Cloud (Google managed). Under EFS, retained prompts and responses are stored in a Cloud Storage bucket in the platform's own project. After a platform replaces either the key or the bucket, it has to keep the old one working until it expires, because Anthropic still needs it for the data already stored. The engineer should leave the old bucket and the old key working even though their replacements are already saved.